Bug reports, support tickets and "this went wrong" examples rank second among input sources in `/claude-api build-eval`, the workflow for building evals of Claude-powered applications. They follow production transcripts or logs in the order of preference. The inputs that someone complained about are often the most valuable ones in an eval set. To find them, the workflow asks the app's developer whether a channel or tracker exists where such reports collect.